The viewer URL printed by `ant beta:sessions connect --web` (`ant` CLI 1.32.0 or later) is good for one opening, within 2 minutes of being printed. The tab that opened it may be reloaded, but viewing the Claude Managed Agents session anywhere else means running the command again. The latest `ant` version reaches the URL through a redirect file in the system's temporary directory. A browser that can't access that directory shows an error such as "File not found" or `ERR_FILE_NOT_FOUND`, and that failure leaves the single opening unused.